`processingStatus` is the value to watch on a Message Batch in the Claude API PHP SDK. Once it equals the string `'ended'`, the batch has finished and its results can be read. To see the current value, code calls `$client->messages->batches->retrieve($batch->id)` repeatedly, a pattern known as polling.

```php
do {
    sleep(30); // example interval
    $current = $client->messages->batches->retrieve($batch->id);
} while ($current->processingStatus !== 'ended');
```

After the loop exits, `$client->messages->batches->resultsStream($batch->id)` supplies the result entries.